The MVP (minimum viable product) stage ends, in Anthropic's Founder's Playbook, when a founder has genuine evidence of product-market fit, no matter how "finished" the product feels. Declaring fit and moving on to the Launch stage is described as a judgment that combines founder intuition with collected evidence. The guide adds that no single data point confirms product-market fit, because it is a pattern that has to hold across multiple iteration cycles before it can be definitively called.